**`Cmd+F` and `Ctrl+F` in the Claude Code VS Code extension**

`Cmd+F` on Mac, or `Ctrl+F` on Windows and Linux, searches your conversation with Claude. Click in the chat panel first, then press the shortcut. The chat panel can sit in an editor tab or in a sidebar, and the sidebar has extra conditions: searching there requires the **New Look** setting and extension version 2.1.339 or later.